**Organization policy errors for Claude Code cloud sessions**

An organization's policy controls whether Claude Code cloud sessions are available, and it can turn them off. When it does, Claude Code shows `Cloud sessions are disabled by your organization's policy`. Claude Code also reports an error when it cannot check the policy at all. A failed verification gives `Couldn't verify your organization's policy for cloud sessions`, and a failed load gives `Cloud sessions aren't available:` followed by the reason the policy couldn't be loaded.